The Checks tab of a model built with the 3-statement-model skill, from Anthropic's anthropics/financial-services repository, uses conditional formatting with five fill rules. A cell containing a pass indicator gets a green fill, one containing a fail indicator gets a red fill, and one containing a warning gets a yellow fill. Difference cells use lighter shades: light green when the difference equals 0 and light red when it does not equal 0.